**Deep inside a request union there's a zip code I need to patch before sending. Shortest route?**

Chain the union's accessor methods. In the Anthropic Go SDK, a request union is a struct with an `Of`-prefixed field for each variant, and its methods expose the subproperties. Each one returns a pointer to the value, if present. Take an illustrative `AnimalUnionParam` value named `animal`, whose `OfCat` variant has an owner with an address:

```go
if address := animal.GetOwner().GetAddress(); address != nil {
	address.ZipCode = 94304
}
```

`GetOwner()` reaches the owner and `GetAddress()` reaches the address within it. Keep the nil check, since the pointer is returned only when the value is present. Assigning through that pointer mutates the nested field.